**Q: Font sizes, table style, colors: what does the competitive-analysis skill in anthropics/financial-services prescribe?**

A: The `competitive-analysis` skill in Anthropic's anthropics/financial-services repository tells Claude to set typography explicitly instead of relying on defaults. Slide titles are 28-32pt bold, section headers 18-20pt bold, and body text 14-16pt, never below 14pt. Table text is 14pt, and sources and footnotes are 14pt in gray. A given element type keeps one size throughout the deck. Tables get a bold, light gray header row, with numbers right-aligned, text left-aligned and enough padding that text doesn't touch the borders. The palette is limited to 2-3 muted colors (navy, gray and one accent), and each color keeps the same meaning on every slide.